**Worked example: reading the results of the Claude Cookbook RAG guide**

Anthropic's Claude Cookbook guide on Retrieval Augmented Generation (RAG), dated July 2, 2024, started from a basic pipeline in which Claude answers from a knowledge base. It then made a series of targeted improvements, using two advanced techniques: summary indexing and re-ranking with Claude. Five metrics tracked the outcome. In the recorded run, Claude 3 Haiku handled generation and Claude 3.5 Sonnet served as the judge.

| Metric | Basic RAG | After improvements | Change |
|---|---|---|---|
| Average precision | 0.43 | 0.44 | +0.01 |
| Average recall | 0.66 | 0.69 | +0.03 |
| Average F1 score | 0.52 | 0.54 | +0.02 |
| Average Mean Reciprocal Rank (MRR) | 0.74 | 0.87 | +0.13 |
| End-to-end accuracy | 71% | 81% | +10 points |

Begin with the four decimal averages. Precision, recall and F1 each rose by three hundredths or less, with precision moving the least. MRR was the outlier among the four, climbing from 0.74 to 0.87.

Next, look at end-to-end accuracy. It went from 71% to 81%, a gain of ten percentage points. A reader who checked only precision or F1 would have seen small movements and missed the two largest changes.

Finally, keep the models attached to the figures. Every number in the table belongs to the pairing of Claude 3 Haiku as generator and Claude 3.5 Sonnet as judge. A re-run on current models should be expected to produce different absolute values.